On launch day, a board-game café's reservation agent is turned away by the booking server. The owner's token was saved weeks earlier, but it was registered against the staging address, and the agent now connects to production.

Claude Managed Agents (beta) looks up MCP credentials by `mcp_server_url`. When the agent connects to a server at that URL, the token from the session's vault, the user's collection of stored credentials, is injected automatically. When no credential matches, the platform does not skip the connection. It attempts it unauthenticated, and the attempt errors if the server requires authentication.

An authentication error can therefore mean that no token was sent at all. The developer should check that a vault in the session's `vault_ids` holds a credential for the production URL. Because `mcp_server_url` is locked after creation, correcting it means archiving the staging credential and creating a new one.